Viktor is working two deals at once, and each new chat with Claude begins with him uploading the same annual report and explaining the background again. Claude's projects feature solves this for complex financial analyses. A project builds a knowledge base that Claude can reference across multiple conversations, so context carries through the whole analysis. Following the recommended practice for Claude for Financial Services, Viktor would create a separate project for each deal or investment thesis and upload the relevant source materials, such as 10-Ks, investor presentations and financial models. He would keep different analysis phases organized in dedicated project spaces and use clear naming conventions so that everything is easy to find later.